Intuit is a global financial technology platform for consumers and small businesses. It integrated Claude into its AI financial assistant so that millions of TurboTax customers would receive clear and accurate tax explanations. Anthropic's Intuit case study reports two outcomes from this integration: more customers successfully filed their taxes in 2024, and helpfulness ratings went up.